Darnell, a network engineer, wants the commands that Claude runs in coding sessions to reach only the company's package mirror and Git server. His teams use Code, the Claude Code interface embedded in Claude Desktop on third-party (3P).

The key for this is `allowedEgressHosts`, which lists the hosts that shell commands can reach. Its name depends on the deployment. On a Claude apps gateway, and on Claude Desktop versions before 19.28495.0, Darnell must use the earlier name, `coworkEgressAllowedHosts`.

The list has limits. It doesn't block Web Fetch to other hosts, so it isn't a complete network boundary for the session. It reaches shell commands through a sandbox, and those commands run unsandboxed on Windows devices and on some other machines and configurations. It is also managed policy, which Claude Code by default ignores when a session has Claude Code's own managed settings.